**The catalog refresh in Anthropic's Small Business plugin**

Anthropic's Small Business plugin, kept in the anthropics/knowledge-work-plugins repository on GitHub, includes a skill named `seo-ai-visibility`. One of that skill's reference files, `reference/catalog_refresh.md`, describes a bulk product pass for online stores. The pass has three stages: score every product, rewrite the worst, and apply the changes in batches that the store owner has approved.

The refresh can reach a catalog in three ways. Shopify and Wix are the two connected paths. Wix exposes a full read/write site API, so a bulk catalog and site refresh applies directly on Wix just as it does on Shopify, and the scoring, the revenue ordering and the batch gates (the approval required before each batch) are the same on both. A store with neither connection supplies a product CSV export. The skill then returns a corrected CSV for import, produced with the same scoring and rewriting.

Scoring looks at four fields on each product: the title, the description, the image alt text, and the SEO title and description. Each field is marked pass or fail, and each mark carries a reason. A fifth check looks across products for duplicate descriptions and flags the clusters that share text. The reference justifies this check by noting that stores "routinely have the same paragraph on forty products."

The order of the stages matters. Claude is instructed to run the scoring pass over the entire catalog before it writes anything, because the owner needs to see the size of the problem first. Rewriting begins only after that whole-catalog picture exists.